`closure_hour` is the resource name for Zoom Contact Center closure sets in the Operating Hours table of the Zoom plugin's granular OAuth scopes reference. The write, read, update and delete actions on it create, get, update and delete a closure set, as in `contact_center:write:closure_hour:admin`. Closures are listed with `contact_center:read:list_closure_hours:admin` and their queues with `contact_center:read:closure_hour_queue:admin`. The scope for listing closures' flows is spelled `contact_center:read:clousre_hour_flow:admin` in the reference, with "clousre" in place of "closure".